**Fields of an EKS federation rule besides `match`**

`name`, `issuer_id`, `target`, `workspace_id`, `oauth_scope` and `token_lifetime_seconds` accompany `match` in a Claude API Workload Identity Federation (WIF) rule for Amazon EKS. The `issuer_id` is a federation issuer ID beginning with `fdis_`, `target` points at an Anthropic service account (`svac_...`), and `workspace_id` begins with `wrkspc_`. The scope and lifetime below are example values.

```json
{
  "name": "prod-inference",
  "issuer_id": "fdis_...",
  "match": {
    "subject_prefix": "system:serviceaccount:inference:inference-worker",
    "audience": "https://api.anthropic.com"
  },
  "target": { "type": "service_account", "service_account_id": "svac_..." },
  "workspace_id": "wrkspc_...",
  "oauth_scope": "workspace:developer",
  "token_lifetime_seconds": 3600
}
```